According to the design-system skill in Anthropic's Design plugin, a component is a reusable UI element with five defined aspects. It has variants (primary, secondary, ghost) and states (default, hover, active, disabled, loading, error). It comes in sizes (sm, md, lg), has behavior made up of interactions and animations, and has accessibility defined through ARIA and keyboard support.